**Q: Every row in my usage report has `model`, `product` and `speed` set to null. Is our data broken?**

Most likely you didn't group by them. In the legacy Claude Enterprise report `GET /v1/organizations/analytics/usage_report`, a dimension field is populated only when that dimension appears in `group_by[]`; otherwise it is null. The rule covers `claude_tag_category`, `claude_tag_user_id`, `context_window`, `inference_geo`, `model`, `product`, `rbac_group_id`, `slack_channel_id` and `speed` (whose values are `fast` or `standard`). Ask for the ones you need, with an API key that has the `read:analytics` scope:

```bash
curl -G https://api.anthropic.com/v1/organizations/analytics/usage_report \
    -H "Authorization: Bearer $ANTHROPIC_API_KEY" \
    -d 'starting_at=2026-09-01T00:00:00Z' \
    -d 'group_by[]=model' \
    -d 'group_by[]=product' \
    -d 'group_by[]=speed'
```

Some fields, `model` and `product` among them, can still be null on a grouped row when the usage can't be attributed.